Control over who can see what company data is handled by gateways placed in front of MCP servers in the Claude deployment at World Wide Technology (WWT). The servers are fed from two directions: endpoints supply the structured data, while a dedicated platform supplies the unstructured data. Anthropic's case study on WWT describes this arrangement as the way Claude reaches the data it needs for employees' work.